`cwd` and `repo`, the two directory parameters of a Claude Code deep link (`claude-cli://open`), suit different teams. `cwd` takes an absolute path and fits when everyone who clicks has the project at that same path, as with a standardized devcontainer or VM image. `repo` takes a GitHub `owner/name` slug and fits a shared link where each person clones to a different location.